# Choosing between `messages.stream()` and `create(stream=True)` in Python

The Anthropic Python SDK has two ways to stream a Messages response. The choice depends on whether the SDK should assemble the result for you.

**Pick `client.messages.stream()` when you want the finished message as well as live output.** The call gives back a `MessageStreamManager`. Used in a `with` or `async with` statement, it yields a `MessageStream`, an iterable object that emits events and accumulates messages. From there you have a second choice:

- To print or forward words only, loop over `stream.text_stream`, which contains just the text deltas.
- To react to different kinds of events, loop over `stream` itself and branch on `event.type`.

The accumulated message remains reachable after the block ends, on one condition: the whole stream must have been consumed inside the context manager.

```python
from anthropic import Anthropic

client = Anthropic()

with client.messages.stream(
    max_tokens=1024,
    messages=[{"role": "user", "content": "Say hello there!"}],
    model="claude-sonnet-5-6",
) as stream:
    for text in stream.text_stream:
        print(text, end="", flush=True)

message = stream.get_final_message()
```

This is the synchronous form. The asynchronous client has the same interface with `async` and `await` added.

**Pick `client.messages.create(..., stream=True)` when the events are all you need.** It returns an iterable of the events in the stream and uses less memory. The most notable difference is that it does not build a final message object for you.

```python
for event in client.messages.create(
    max_tokens=1024,
    messages=[{"role": "user", "content": "Say hello there!"}],
    model="claude-sonnet-5-6",
    stream=True,
):
    print(event)
```